The default template of the case-brief skill in the claude-for-legal law-student plugin sets out what each part of a good brief contains. Facts are limited to those the court relied on, in two to four sentences. Procedural posture takes one sentence. The issue is phrased as a yes/no question, and the holding is one sentence giving yes/no plus the rule. Reasoning gets three to five sentences, with the note "This is where the law is." The rule is the portable takeaway that goes in the student's outline.